**Q: I'm new to this plugin. If I ask Claude to set up the morning plant pulse to run every night, will it put it on a schedule for me?**

The Claude for Manufacturing plugin does not schedule itself. Its morning-plant-pulse skill supplies a run that is safe to execute unattended, and the host supplies the trigger that starts it. Because of that split, the skill tells Claude never to tell a user that the report has been scheduled. The skill draws the line on wording: describing the run as an overnight run is accurate, while claiming to have scheduled it is not. Further scheduling guidance sits in the plugin's shared file `../../shared/scheduling.md`.